Which type should streaming code expect when the Claude API reports an error after the stream is under way? Each of the latest SDKs funnels all of these error events into one type, whatever the cause. Rust gives `StreamError::Event` and Go gives `*anthropic.Error`. C# uses `AnthropicSseException`, Java uses `SseException` and PHP uses `APIStatusException`. In TypeScript the type is `APIError`, and in Python it is `APIStatusError`.